Where does the list of reachable sites go? Hana runs a knitting-pattern converter on one Docker Compose host and has started typing an `egress:` block into `compose.config.yaml` so that her agent can reach two sites through the outbound proxy.

She should delete that block. On the Compose stack of self-hosted Claude Managed Agents, the proxy is the egress gateway, `cma-egress`, and its Compose file, `docker-compose.egress.yml`, already sets the server's other `egress` settings. The allowed hosts belong in `.env`, in the directory that holds `docker-compose.yml`, as `CMA_EGRESS__ALLOWED_HOSTNAMES` with commas between the names:

```bash
echo 'CMA_EGRESS__ALLOWED_HOSTNAMES=api.github.com,patterns.example.com' >> .env
echo 'COMPOSE_FILE=docker-compose.yml:docker-compose.egress.yml' >> .env
docker compose up --build -d
```

The second line loads the gateway's file. Each hostname must be exact and public, with no wildcards, and the gateway connects to no host outside the list.